# Decision guide: interactive login or federation for `org:admin` access

Two routes lead to an `org:admin` OAuth token for the Claude Admin API, the API under `/v1/organizations/*` that manages an Anthropic organization. The choice depends on who makes the calls.

| Caller | Route | Renewal |
| --- | --- | --- |
| A person in a shell | `ant` CLI login | Manual, after a 401 |
| CI or another automated workload | Workload identity federation | Automatic, before expiry |

**A person is at the keyboard.** Use a separate CLI profile for the admin login, which keeps everyday `ant` commands at their ordinary access level, and hand the token to the shell:

```bash
ant auth login --profile admin --scope "org:admin" --base-url https://api.anthropic.com
unset ANTHROPIC_BASE_URL
export ANTHROPIC_AUTH_TOKEN=$(ant auth print-credentials --profile admin --access-token)
```

The token doesn't last long, and repeating the export is the response to a 401.

**A pipeline makes the calls.** Automated workloads should not log in interactively. Workload identity federation exchanges the workload's identity token, a JWT, for an access token according to a federation rule. For admin access the rule has `oauth_scope: org:admin` and targets a service account whose `organization_role` is `admin`. A human has to create this particular rule in the Claude Console.

The job then needs these variables:

- `ANTHROPIC_FEDERATION_RULE_ID`: the `org:admin` rule, an ID of the form `fdrl_...`.
- `ANTHROPIC_ORGANIZATION_ID`: the organization's UUID.
- `ANTHROPIC_IDENTITY_TOKEN_FILE`, the path to the JWT, or `ANTHROPIC_IDENTITY_TOKEN`.
- `ANTHROPIC_SERVICE_ACCOUNT_ID`: optional, the rule's target service account (`svac_...`).

With those set, an SDK client constructed with no arguments performs the exchange and refreshes the access token before it expires. The `ant` CLI handles the exchange the same way.